**Is it true that someone at Cyera saved about 12 hours a week by having agents talk to other agents about tickets?**

That matches what Joe Tustin, Cyera's Principal Technologist for Applied AI, reported. The team used to spend at least an hour every week in a meeting going through all the tickets. Now everyone has an Asana agent. The person who manages the Asana call has her agent contact everyone else's agents and make sure everything is up to date. Tustin said this saved her around 12 hours a week, that the call runs much more smoothly, and that Claude does the heavy lifting.